Does an end customer still need an Enterprise Frontier Safeguards (EFS) verification link after the platform serving them Claude has marked them as eligible? On Claude Platform, no: there is no link to create and none to send. The reason is that the mark substitutes for Anthropic's own verification of that customer. The same reasoning lets the platform leave aside a link the Claude Console might show while a user profile is being added or marked, which points to the Verification Portal at https://portal.anthropic.com.